Claude Code cloud sessions can generate or update technical documentation. The kinds of documentation include README files, API documentation, code comments, and user guides. A cloud session runs on cloud infrastructure with code from your GitHub repository, so you select the repository, describe the documentation work you want done, and review the result after Claude has finished.